Beta and research preview features on Claude Platform might not be covered by customer-managed encryption keys (CMEK) unless Anthropic explicitly lists them as covered. Memory stores (beta) and dreams (research preview) in Claude Managed Agents (beta) are examples that are listed. Anthropic's list of features that CMEK turns off or changes is not exhaustive, and a team should review it together before setting up CMEK.